The Admin API handles invites for Claude Enterprise organizations in two ways: it can send them and it can withdraw them. Anthropic announced this on July 14, 2026, as part of a user management beta open to every Claude Enterprise organization. Invite requests, like member requests, are made without a beta header.